The rollout strategy of a Helm install of the Claude Enterprise MCP tunnel stack needs changing in one situation: when you must run at the tunnel client limit. Keep this in mind when you deploy a new route or setting, which is done by applying a change to the install. The condition is stated specifically for Helm.